**Recipe: open search, narrow fetch (Claude Managed Agents, Python SDK)**

*Goal.* Build an agent that may search broadly, minus one unwanted host, while reading full pages from only two sites.

*Why it works.* In Claude Managed Agents (beta header `managed-agents-2026-04-01`), `web_search` and `web_fetch` each own a domain list, and neither inherits the other's. Search can therefore use `blocked_domains`, a denylist of hosts the tool never reaches, while fetch uses `allowed_domains`, an allowlist of the only hosts it may reach. A single entry takes one of the two lists, and a list tops out at 64 domains.

```python
import json

client = Anthropic()

agent = client.beta.agents.create(
    name="Research Agent",
    model="claude-opus-5-6",
    tools=[
        {
            "type": "agent_toolset_20260401",
            "configs": [
                {
                    "name": "web_search",
                    "blocked_domains": ["ads.example.com"],
                    "user_location": {
                        "type": "approximate",
                        "country": "US",
                        "timezone": "America/Los_Angeles",
                    },
                },
                {
                    "name": "web_fetch",
                    "allowed_domains": ["docs.example.com", "arxiv.org"],
                    "max_content_tokens": 50_000,
                },
            ],
        }
    ],
)

for tool in agent.tools:
    if tool.type == "agent_toolset_20260401":
        print(json.dumps([config.to_dict() for config in tool.configs], indent=2))
```

*Reading the call.* The restrictions travel in `tools`, inside the toolset of type `agent_toolset_20260401`. Its `configs` array has one entry per tool being configured, and `name` says which tool the entry is for.

*The two extra settings.* `user_location` belongs on the search entry and localizes results, here to the US and Pacific time. `max_content_tokens` belongs on the fetch entry and caps how much fetched page content enters the context.

*Checking the result.* The closing loop picks the toolset out of `agent.tools`, turns each config into a dictionary with `to_dict()`, and prints the list as indented JSON. Look for the denylist under `web_search` and the allowlist under `web_fetch`.